**Pairing a `PostToolUse` hook with a `/fix-lint` skill**

A `PostToolUse` hook in Claude Code can run your linter and send the resulting errors to Claude. The hook fires on its lifecycle event without Claude deciding to run it. Add a skill, such as one named `/fix-lint`, to give Claude your own rules for fixing those errors. The two extensions split the job: the hook runs the check and reports, and the skill supplies the instructions Claude follows for the repair.